**Troubleshooting: something I imported isn't in Claude's memory**

*Symptom:* You pasted an export from another AI provider into Claude's import text box, clicked "Add to memory," and a detail seems to be missing.

**Identify your memory version.** Timing depends on it. Settings > Memory, or a "Generate memory from chats" setting in Settings > Your Claude in the updated layout, means the new experience. Memory under Settings > Capabilities, or a "Generate memory from chat history" setting in the updated layout, means legacy.

**Allow time.** In the new experience, updated memory appears shortly after the import completes. In the legacy experience, it appears within 24 hours.

**Review what was stored.** An import extracts key information. The new experience saves it as individual memory entries, visible in the memory panel. The legacy experience saves individual memory edits, reviewed by clicking "Manage edits."

**Consider the topic.** Claude's memory is designed to focus on work-related topics, so imported personal details unrelated to work may not be retained.

**Consider the feature's status.** Memory imports are experimental and in active development, and Claude may not always successfully incorporate imported memories.

*Fix in the new experience:* Add the detail yourself. Go to Settings > Your Claude and select "Open" next to Claude's memory (Settings > Memory in the older layout), then type it in the "Tell Claude what to change" box. Asking Claude in chat is the other way to add it.